**Design note: capping the input cost of one PDF summary**

*Context.* Our app sends user-uploaded PDFs to Claude Opus 5.5 (`claude-opus-5-5`) through the Claude API and returns a summary. Longer requests cost more, and we want a ceiling on what a single summary can cost.

*Current behavior.* We don't count tokens today, which has two consequences. We discover that a PDF is too long only when the request fails. And any PDF that fits the model gets sent, whatever the request costs.

*Proposal.* Call `client.messages.count_tokens()` before each request to get its number of input tokens. Send the request when the number is under a limit we set, and ask the user for a shorter file when it isn't.

*Cost of the extra call.* Token counting is free. Its rate limit is also separate from the rate limit for sending messages, so adding one count per upload doesn't use up any of our limit for summaries.

*Choosing the limit.* The models overview page gives two numbers per model that we need. One is the context window, the most tokens a model can take in one request, including Claude's answer; our limit must stay below it with room for that answer. The other is the price for each million input tokens.

*Decision.* We set the limit at 200,000 tokens. Because that is a fifth of a million, the input of any one request to Claude Opus 5.5 will cost at most about a fifth of the model's price per million input tokens. The cap applies to the input side of the request.